A corporate development analyst notices that in a target profile "(2.3%)" lines up on the right of its column while "$124.7B" sits on the left, and he wonders whether something broke.

Nothing did. In the S&P Global plugin's tear-sheet skill (anthropics/financial-services), `createTable` right-aligns a body cell only when it is outside the first column and passes the `isNumeric` helper. All other cells are left-aligned.

```javascript
function isNumeric(val) {
  if (typeof val !== "string") return false;
  const cleaned = val.replace(/[,$%()]/g, "").trim();
  return cleaned !== "" && !isNaN(cleaned);
}
```

The helper strips commas, dollar signs, percent signs and parentheses, then checks that what remains is non-empty and a number. "(2.3%)" becomes "2.3" and passes, as does "4,916". "$124.7B" keeps its letter and fails. A number in the first column stays left regardless.